Grants, loans, tax credits, and technical assistance from federal, state, and philanthropic programs are gathered into one collection that numbers in the thousands and draws on more than 100 sources. This collection is the Find Funding feature of Maryland Community Compass. In its Claude marketplace listing, the platform ranks it among the most comprehensive databases of public and private funding in Maryland, which is the listing's own description.